**Q: Which bootstrap values does Claude Desktop remember at the next launch?**

Each device that gets its configuration from a bootstrap server (your organization's HTTPS endpoint for per-user settings) keeps a small record of the last response it applied. When the response sets them, the record includes these values:

- `deploymentOrganizationUuid` and `deploymentDisplayName`
- `disableEssentialTelemetry` and `disableNonessentialTelemetry`
- `disableDeploymentModeChooser`
- `microsoftAuthBroker`
- `modelCatalogUrl`
- `quickEntryDefaultShortcut`
- Some restrictions that the response turns on, such as `isLocalDevMcpEnabled` set to `false`

These aren't the whole record, which can also hold a few other values and marks. Claude Desktop applies the saved settings at the next launch until it applies a new response. Signing out deletes the record.